**Trashing a Linear project and setting its milestones**

Removing a Linear project should not be done with `projectArchive`, which is deprecated. The call that trashes it is `projectDelete(id)`, and the one that brings it back is `projectUnarchive(id)`. Adding a milestone takes the project's ID, a name and a target date, passed to `projectMilestoneCreate`. A milestone can then be read with `projectMilestone(id)`, or a project's milestones with `project { projectMilestones }`. These notes on Linear's GraphQL API appear in the linear-api skill of Anthropic's claude-tag-plugins repository.

```graphql
projectMilestoneCreate(input: {projectId, name, targetDate})
```